CMEK setup for Claude Platform on AWS follows its own instructions, distinct from the general AWS KMS setup, even though the key is still an AWS KMS key. CMEK means customer-managed encryption keys: the customer holds a key and Anthropic encrypts certain data at rest with it. The Claude Platform on AWS instructions apply to organizations whose Claude Console sidebar shows **Account managed by AWS**, and the Admin role is required to carry them out.